Conference organizers use a Claude-based sorter to assign talk proposals to tracks. They asked for better accuracy, got it, and have watched it flatten. The developer notices that latency and cost were never touched and wonders whether to start on them.

The `/claude-api hillclimb` workflow offers a change of target before stopping. Once the original goal plateaus, the candidate is the untried guardrail metric or performance field with the most headroom. Another round points the analyzer, which reads transcripts and proposes changes, at that measure, under the constraint that the accuracy already won must not regress.

He asks first. The organizers set the goal and may consider the job finished, so retargeting needs their approval. The loop stops when no metric has obvious room left; otherwise he reports the best variant so far and lets them decide.